`BetaThinkingConfigParam`, imported from `anthropic.types.beta` in the Claude Python SDK, types the `thinking` argument of `client.beta.messages.create`. The value below uses adaptive thinking and makes the request fail with a 400 when a thinking block fails the prefix check, the test that models such as Claude Fable 5.1 apply to sent-back thinking. It requires the `thinking-binding-controls-2026-08-01` beta header.

```python
from anthropic.types.beta import BetaThinkingConfigParam

THINKING: BetaThinkingConfigParam = {
    "type": "adaptive",
    "block_binding": {"prefix_mismatch_behavior": "error"},
}
```